A spreadsheet modeler is about to pass his workbook to a colleague who will turn it into graphs, and he wonders which parts will be inspected.

Task 4 (Chart Generation) of the initiating-coverage skill, in Anthropic's anthropics/financial-services repository, checks two groups of items before starting. For Task 2, the financial model Excel file must exist and contain revenue by product (chart 03), revenue by geography (chart 04), historical and projected financials (charts 02, 10, 11 and 12), Bull/Base/Bear scenario analysis (chart 14) and operating metrics (chart 13).

For Task 3, valuation tabs must have been added to the model. The checklist looks for a DCF (discounted cash flow) sensitivity matrix (chart 28), DCF calculation details (chart 29), comparable companies data (charts 30 and 31) and valuation ranges (chart 32). A missing task has to be completed first.